**`mcpdo private`**

`mcpdo private` gives the current shell its own daemon and its own connections. It works by exporting `MCP_INSPECTOR_DAEMON_DIR` and `MCP_INSPECTOR_DAEMON_TOKEN`, so you run it through `eval`. Without it, all shells share one daemon, the background process that holds MCP server connections, and a connection opened in one terminal is usable in another. The separation keeps connections apart, but it is not a security boundary against other processes running as you. `mcpdo` is an experimental client in `@modelcontextprotocol/inspector`.

```bash
eval "$(mcpdo private)"
```